An insurance broker's platform team uses a private Keycloak server for login. Desktop tools on the office network read its metadata to sign in. The team is now exposing a quotes MCP server to Claude Enterprise through an MCP tunnel and has to decide how Claude will find reachable OAuth endpoints.

The options are **Tunnel OAuth configuration**, where a connector setting holds the URLs, and **split metadata**, where the metadata documents are edited. The documents are the authorization server's metadata and the MCP server's `/.well-known/oauth-protected-resource`. Tunnel OAuth configuration is the choice when any of these applies:

* Clients on your own network read either document to sign in.
* You can't edit both documents.
* You prefer no tunnel hostnames in them.
* The authorization server adds its own issuer to the redirect after sign-in, as Keycloak does.

The broker meets the first and last cases, so it picks Tunnel OAuth configuration.